Kwame maintains a tutoring app built on the Claude Messages API. A request that includes `thread` is rejected, and he needs to learn which part of it caused the trouble. The answer is in `ThreadUnsupportedRequestErrorDetails`, whose `error_code` is `"thread_unsupported_request"`. It has an `unsupported` array, and each entry names a request field or an organization setting that Threads do not support:

```json
{
  "error_code": "thread_unsupported_request",
  "unsupported": ["cache_control"]
}
```

The `unsupported` field is optional and may be null, so Kwame's code has to cope when the list is missing. It also needs a path for unfamiliar entries. Anthropic's API reference gives the rule: "On a value you do not recognize, send the full conversation without `thread`." His handler follows it by resending the whole conversation with `thread` left out.